**Worked example: when review becomes the constraint at etoro**

**Setting.** etoro serves millions of people in 75 countries, offering trading, investing, wealth management, and neo-banking through one account. Anthropic's case study lists it as a large EMEA financial services company using Claude Code.

**Problem.** CEO Yoni Assia started running his own fleet of Claude agents in January of etoro's 2026 rebuild. Non-developers with access to the same agents produced working prototypes more quickly than engineers could review them. The hard part was now making those ideas into reviewed, compliant product fast enough.

**Tracing three kinds of change.** The controls that etoro describes determine what happens to each one.

- *A code change.* It arrives as a pull request, a proposal to merge code. Automated code review checks it for gaps against the spec, and it merges through human review.
- *A change to an agent.* It runs through a gated lane, so it has no effect until approved.
- *A brand-new agent.* It passes the same gate. The agent is code in etoro's repository, so the engineering team signs off through a pull request that must pass CI (continuous integration checks).

Every production deploy additionally requires agents to test the release. An agent's memory is the more fluid element, since it changes while the agent works.

**Result on the mobile app.** A small hybrid team of engineers and Claude delivered a full replacement on a modern React Native stack, on time, with most of the new code written with Claude Opus 4.8. Assia, who rated it etoro's best app, said: "Engineers spend their day directing and reviewing instead of typing, and we were able to do a full rebuild in months instead of years."